When a web search runs through the Claude API, there is nothing for the application to execute and no `tool_result` to send for it. The outcome is delivered in the same assistant turn as a `web_search_tool_result` block, placed after the call and linked to it through `tool_use_id`. Client tools work the other way: their `tool_use` blocks wait for the application's reply. A call that the API carries out internally like this is recorded as a `server_tool_use` block.